A recruiter writing job posts wants them to sound like the rest of the company, but a search of the team's Google Drive returns years of unrelated files. The Google Drive tips in the discover-brand skill of Tribe AI's Brand Voice plugin for Claude Cowork suggest several ways in. Shared drives come up because brand materials often live in team-wide shared drives. Recently modified brand documents help identify the latest version. Searching by owner, specifically marketing team members, surfaces brand-owned content. Format is a clue as well: Google Docs and Slides are common formats for living brand documents, and Google Slides presentations may hold brand overview decks. Queries such as "brand guide" and "brand voice" go with these tips.